To get MLflow running in a project from Claude Code, a user can type "set up MLflow for my project". Adding tracing is requested with "instrument my agent with MLflow tracing", and assessment with "evaluate my agent's response quality". For failures there are "analyze this trace — why did it fail?" and "fix this agent issue". All five are suggested prompts for MLflow Skills, a Claude marketplace plugin that needs MLflow 3.8+.